`web_fetch_20250910` is the basic version of Claude's web fetch tool, and it is the only version that Microsoft Foundry deployments hosted on Azure support. Three capabilities of later versions are therefore absent there: dynamic filtering (Claude running code to filter fetched content before it reaches the context window), response inclusion, and cache bypass. A Messages API tool definition that an Azure-hosted deployment supports looks like this:

```json
{
  "type": "web_fetch_20250910",
  "name": "web_fetch"
}
```